The thank-you letters that a charity's donor platform generates in Italian with Claude Sonnet 5.6 are correct but stiff, and they ramble. The prompt behind them is a single line. The developer is hunting for an Italian-specific setting to fix this.

A better prompt is the remedy. General prompt engineering, the practice of improving the instructions given to Claude, raises the quality of multilingual output too, so Anthropic's general prompting guidance applies to Italian letters. Some language-specific habits add to it: state the input and output languages, consider cultural context, and ask for native-sounding phrasing. In Python with the Messages API:

```python
import anthropic

client = anthropic.Anthropic()

message = client.messages.create(
    model="claude-sonnet-5-6",
    max_tokens=1024,
    system="The input is English. Write a short, warm thank-you letter in Italian for a donor in Italy. Use idiomatic speech as if you were a native speaker.",
    messages=[{"role": "user", "content": "Giulia funded 20 school meals."}],
)

print(message.content)
```